**Nightly batch job on `claude-sonnet-4-6` relies on `temperature`. After moving to the Python SDK 1.x, do I need `extra_body` there too?**

No. For `messages.batches.create()`, leave the key in that request's `params` dict. In `anthropic` 1.x, `temperature`, `top_p` and `top_k` were dropped from the TypedDict that describes each request's `params`, so a type checker such as `pyright` or `mypy` flags the key. At runtime the SDK forwards it anyway.

```python
params = {
    "model": "claude-sonnet-4-6",
    "max_tokens": 256,
    "messages": [{"role": "user", "content": "Why is the sky blue?"}],
    "temperature": 0.2,
}
```

Keep it this way only when the job depends on the setting, the pinned model accepts it (Claude Sonnet 4.6 does), and the code sends API version `2023-06-01`. On `2026-10-21` the API rejects all three parameters on every model.